**Brand Voice: What the Plugin Is and What It Contains**

Brand Voice is a plugin listed in the Claude marketplace on claude.com. Its listing gives it three jobs. It discovers a company's brand voice from documents and conversations that already exist, it generates enforceable guidelines, and it validates AI-generated content against the tone and positioning the company has established.

According to the listing, the plugin searches across Notion, Google Drive, Confluence, Gong, Slack and meeting transcripts. It distills the strongest brand signals it finds into a single source of truth and applies them to every piece of AI-generated content.

The plugin ships three kinds of components: skills, commands and agents.

The three skills are brand-voice-enforcement, discover-brand and guideline-generation.

The three commands are written with a leading slash:

- `/discover-brand` searches connected platforms for brand materials and produces a discovery report.
- `/generate-guidelines` generates brand voice guidelines from documents, transcripts, discovery reports or any combination of them.
- `/enforce-voice` applies brand guidelines to content creation.

The five agents are content-generation, conversation-analysis, discover-brand, document-analysis and quality-assurance.

One name recurs across all three groups. There is a discover-brand skill, a `/discover-brand` command and a discover-brand agent, so a mention of "discover-brand" in Brand Voice can refer to any of the three components.